# How to draw a time-series chart with the data-visualization skill's pattern

The `data-visualization` skill in the Data Analyst plugin (`data`) of Anthropic's knowledge-work-plugins repository includes a matplotlib recipe for trends. The steps assume a DataFrame `df` with `category`, `date` and `value` columns.

1. **Confirm the chart type.** A trend over time calls for a line chart, or an area chart if the values are cumulative or show composition. Comparing categories is a job for vertical bars, and ranking is a job for horizontal bars.

2. **Load the libraries and style.**

```python
import matplotlib.pyplot as plt
import matplotlib.ticker as mticker
import seaborn as sns
import pandas as pd
import numpy as np

plt.style.use('seaborn-v0_8-whitegrid')
```

The skill's setup also updates `plt.rcParams` to a (10, 6) figure at dpi 150 with font size 11. Axis titles are bold at 14, axis labels are 11, tick labels and the legend are 10, and figure titles are 16.

3. **Plot one line per group.** Looping over `df.groupby('category')` gives each category its own line of width 2, identified in a framed legend at upper left.

```python
fig, ax = plt.subplots(figsize=(10, 6))

for label, group in df.groupby('category'):
    ax.plot(group['date'], group['value'], label=label, linewidth=2)

ax.set_title('Metric Trend by Category', fontweight='bold')
ax.set_xlabel('Date')
ax.set_ylabel('Value')
ax.legend(loc='upper left', frameon=True)
```

4. **Finish and save.** Hide the top and right spines (the border lines around the plot area), format the x-axis dates, tighten the layout and write the file.

```python
ax.spines['top'].set_visible(False)
ax.spines['right'].set_visible(False)
fig.autofmt_xdate()
plt.tight_layout()
plt.savefig('trend_chart.png', dpi=150, bbox_inches='tight')
```

The skill's bar and histogram patterns use the same spine, layout and save calls with different file names.